**Safety Case and Transcript storage** is where you select the Case bucket for Enterprise Frontier Safeguards (beta) on Claude Platform. That bucket receives Safety Cases, which are Anthropic's requests to investigate messages, and it can live on Amazon S3 or Google Cloud Storage. Paths depend on the provider. If the bucket is on Google Cloud Storage and was set up with the Terraform file from the Claude Console, every path begins with a folder named after your Anthropic organization ID, as in `<organization ID>/review-cases/`.